To keep a cycling-gear comparison site current, its developer maintains a brittle scraper and a PDF parser. He wants Claude to find new product announcements and to read the manufacturer spec sheets that he points it to.

Two server tools on the Claude API handle this on Anthropic's infrastructure, with no handler code. Web search finds information beyond Claude's knowledge cutoff and cites its sources. Web fetch retrieves the full content of specified webpages and PDF documents. In the Python SDK, search is enabled like this:

```python
client = anthropic.Anthropic()
response = client.messages.create(
    model="claude-opus-5-6",
    max_tokens=4096,
    tools=[{"type": "web_search_20260209", "name": "web_search"}],
    messages=[{"role": "user", "content": "Which gravel bikes were announced recently?"}],
)
```

Clicking through a dealer's bike configurator is a different job. Navigating, reading and interacting with webpages in his own browser environment calls for the browser use tool, a client tool whose calls his application runs.